The record of what has happened on a matter in Anthropic's litigation-legal plugin (claude-for-legal repository) is only ever added to, and its newest entry comes first. It starts with one dated entry titled "Matter opened", which notes that intake was completed, gives the slug (the matter's short folder name) and the active status, and keeps any initial context worth preserving that goes beyond `matter.md`. The `matter-workspace` skill stores this log as `history.md` in each matter's folder.